**Q: Which topics does the Pixeltable plugin for Claude actually give guidance on?**

Six areas of Pixeltable's declarative table framework are named in the plugin's Claude marketplace listing: tables, computed columns, embedding indexes, user-defined functions (UDFs), tool-calling agents, and integrations with AI providers. The provider integrations number 25+, with OpenAI and Anthropic among them. The listing describes the help as "expert guidance" on these topics, aimed at people building multimodal AI applications. In practice, that means the Pixeltable plugin addresses both the data structures of an application, such as its tables and indexes, and the AI pieces attached to them, such as agents that call tools and providers wired in as computed columns.